**Q: How do I measure PR size in a Claude Approvals condition? I was going to gate small changes on line count alone.**

A: Line count exists, with a catch. `pr/diff_lines` holds the changed lines in the whole pull request, as in `"pr/diff_lines <= 20"`, but one binary file, such as an image, can put the count above any number you set.

You can also count files in `.claude/approvals.yml`. `pr/files_changed`, `pr/files_added`, and `pr/files_removed` count over the whole pull request. `rule/files_changed`, `rule/files_added`, and `rule/files_removed` count only among the files that the rule's `paths` match. Comparing the two tests whether the rule matches every changed file:

```yaml
  - purpose: "Docs take two people, or one when only docs change."
    paths: ["docs/**"]
    verdict: { claude: comments, seats: 2 }
    override:
      - { if: "rule/files_changed = pr/files_changed", verdict: { claude: comments, seats: 1 } }
```